**Pilot shortcuts that block the 0.20.0 server**

A game studio set up self-hosted Claude Managed Agents 0.17.0 quickly for a pilot. Everyone was made an administrator to avoid permission questions, and the placeholder key from the sample settings was never changed. The studio now wants to upgrade.

Either shortcut keeps release 0.20.0 from starting. The server rejects a setup that hands `admin` to all callers, whether through `default_role` or through a catch-all group pattern such as `*`. The studio should assign `admin` to named groups only. Staff who end up with a lower role will see just the things that they created, so the team should decide who needs the wider view.

The second blocker is the sample server API key, `<pick-a-strong-server-api-key>`. Its value is publicly known, and 0.20.0 won't run with it. The studio replaces it with a key of its own before switching releases.